After a laptop crash in the middle of a long job, a genealogy site's developer has lost the terminal output from an agent that was assembling a family timeline. One thing survived in a log file: the run's ID. Where does the job stand, and how much has it used?

Claude Managed Agents answers both from the session object. A session is one run of an agent, and the Python SDK fetches it by ID with `client.beta.sessions.retrieve`, part of the beta namespace. The returned object carries `status` for the session's state and `usage` for its usage.

```python
import anthropic

client = anthropic.Anthropic()

session = client.beta.sessions.retrieve(session_id="sesn_011CZxAbc123Def456")
print(session.status, session.usage)
```

The ID from the log goes into `session_id`. One value that `session.status` can hold is `"terminated"`, which a script can compare against before it tries to follow the session further.